If a new entity has no high-volume wallets, the rollup rules step of a TRES Finance onboarding may not apply, and the user is free to skip it, as with any step that isn't relevant. Otherwise the steps run in sequence, each followed by a short recap from Claude and a check that the user wants to continue. That pacing is set by the tres-onboarding skill of the TRES Finance plugin for Claude Code.